An AWS KMS key with access granted through IAM instead of the key policy, a Google Cloud KMS key whose primary version is disabled, and an Azure Key Vault role assignment not yet in effect can each fail Anthropic's check on a customer-managed encryption key (CMEK). Each of the three services has its own set of verification failure causes, so troubleshooting starts from the service your key is in. When the check fails as you add the key on claude.ai, the error reads "The encryption key couldn’t be added."